# Briefing: nested collections in the Zoom Rooms API

Many Zoom Rooms API paths follow one shape: a collection path for listing and adding, and an item path that ends in an identifier. The `rooms.md` endpoint inventory in the Zoom plugin for Claude (anthropics/knowledge-work-plugins) shows where the shape holds and where it varies.

**Device profiles have the full set.** On `/rooms/{roomId}/device_profiles`, `GET` lists profiles (`getRoomProfiles`) and `POST` creates one (`createRoomDeviceProfile`). Appending `/{deviceProfileId}` gives `GET` (`getRoomProfile`), `PATCH` (`updateDeviceProfile`) and `DELETE` (`deleteRoomProfile`). A fixed child path, `GET /rooms/{roomId}/device_profiles/devices`, gets device information (`getRoomDevices`).

**Calendar resources have no listed update.** On `/rooms/calendar/services/{serviceId}/resources`, `GET` lists (`getCalendarResourcesByServiceId`) and `POST` adds (`addACalendarResourceToCalendarService`). The item path ending in `/{resourceId}` has `GET` (`getCalendarResourceById`) and `DELETE` (`deleteACalendarResource`).

**The background image library mixes both patterns.** Under `/rooms/content/background`, `/folders` takes `GET` and `POST`, and `/folders/{folderId}` takes `GET`, `PATCH` and `DELETE`. Contents are narrower: `GET /contents` lists them, `/contents/{contentId}` takes `GET` and `DELETE`, and `GET /defaults` lists the default library contents.

**Some room paths carry a single operation.** `GET /rooms/{roomId}/devices` lists a room's devices (`listZRDevices`), `GET /rooms/{roomId}/sensor_data` gets its sensor data (`getZRSensorData`), and `GET /rooms/{roomId}/virtual_controller` gets the virtual controller URL (`getWebzrcUrl`). Changing a room's location is `PUT /rooms/{roomId}/location` (`changeZRLocation`).